Breakeven synergies, as defined in the merger-model skill of Anthropic's anthropics/financial-services repository, are the minimum synergies needed for a deal to be EPS-neutral in Year 1. EPS-neutral means that the acquirer's earnings per share are neither raised (accretion) nor lowered (dilution) by the transaction. The calculation is Step 6 of the skill's seven-step workflow, after sensitivity analysis and before output.